# The `/buyer-list` Command in Anthropic's Investment Banking Plugin

Anthropic's GitHub repository anthropics/financial-services contains an Investment Banking plugin, and one of its slash commands is `/buyer-list`. The command builds a buyer universe for a sell-side process. A sell-side process is one run on behalf of the party selling a company, and the buyer universe is the set of parties that might acquire it. For this command the universe spans two groups: potential strategic acquirers and potential financial acquirers.

The command is defined in `plugins/vertical-plugins/investment-banking/commands/buyer-list.md`. The whole file reads:

```markdown
---
description: Build a buyer universe for a sell-side process
argument-hint: "[company or sector]"
---

Load the `buyer-list` skill and build a universe of potential strategic and financial acquirers.

If a company or sector is provided, use it. Otherwise ask the user for the target company details.
```

The front matter, the block between the two `---` lines, holds a one-line description and an argument hint. That hint, `"[company or sector]"`, signals that the user may name either a single company or a sector.

Two instructions to Claude follow. The first directs it to load a skill that shares the command's name, `buyer-list`, and to assemble the list of strategic and financial acquirers. The command file does not spell out a method for choosing buyers. The plugin's README lists that skill under Deal Materials with the description "Strategic and financial buyer universe."

The second instruction deals with input. When a company or sector accompanies the command, Claude is told to work from it. When neither is given, Claude is told to ask the user for the target company details.